**`credentials: "include"` on a Claude connector's file target**

`"include"` is a value of the `credentials` field on a target, the object that says where Claude sends or gets one file in the experimental `io.modelcontextprotocol/files` MCP extension. It makes Claude transfer the file with the `Authorization` header that it sent on the tool call. The value is available when the target's URL has the same scheme, host, and port as the connector's address. The MCP server's own application must serve that URL, since another application on the host would receive the user's token. The server also checks that the token belongs to the user who was issued the target.